Runpod, the plugin listed in the Claude marketplace, does more than execute tasks on pods, serverless, templates and volumes. It also includes conceptual guidance and worked golden paths. The listing adds these two items after its description of running Runpod tasks with `runpodctl` and `flash`, so the plugin combines task execution with guidance and worked paths.